A benefits-administration company has two existing arrangements with Anthropic: a Business Associate Agreement (BAA) and Legacy Zero Data Retention (ZDR). A developer building an internal engineering-docs search tool wants Claude's most capable models with zero retention, and figures the quickest route is to declare the current organization free of protected health information (PHI).

Enterprise Frontier Safeguards (EFS), in beta, is the offering that pairs ZDR with those models, but a company holding both a BAA and Legacy ZDR should use EFS in a new organization. The declaration is the step to avoid. The company should not confirm that its current organization is free of PHI, whether in the Verification Portal or through its account team.

After the new organization is in place, PHI still stays out of any workspace that uses EFS, because EFS is not HIPAA-eligible and the BAA doesn't cover it.